bubblewrap is the software that sandboxes Claude's code on a server, lab machine, or cluster connected to Claude Science (beta). If connecting the machine needs `sudo` and you don't have it, ask the machine's admin to run the line shown in the terminal, which installs bubblewrap. After that, run the **Add compute** command again.